Batch processing is a Claude API cost lever that lowers spend without lowering output quality, but it adds latency. Whether it fits a workload depends on latency tolerance, which a cost profile establishes by asking one question: is a user waiting on every response, or can some of the work be batched? The answer can cover part of an application, since the question is whether some work can batch, not whether all of it can.